# Glossary for Resumable Messages

These terms belong to Resumable Messages, a beta feature of the Claude API in which a long assistant turn can pause and finish over several requests.

**Beta header.** The value `resumption-2026-10-08`, sent on the first request of the turn and on each resuming request. In the Python SDK it is passed as `betas=["resumption-2026-10-08"]` to `client.beta.messages.stream(...)`.

**First request.** The request that opens the turn. It turns the feature on with `"resumption": {"type": "enabled"}` and carries no token.

**Resuming request.** A request that continues a paused turn. Its parameter has one more key: `"resumption": {"type": "enabled", "token": "<token of the paused response>"}`.

**Resumption token.** The string at `stop_details.resumption.token` in a paused response.

**`available`.** The value of `stop_details.resumption.type` that tells the client a token is present and the turn can continue. The client keeps resuming for as long as it sees this type.

**`content`.** The list of blocks that are complete. These are the blocks that a resuming request returns to the API in an `assistant` message.

**`incomplete_content`.** The list of unfinished items at the moment of the pause, for example `{ "type": "incomplete_text", "text": "An ind", "citations": null }`. It exists to inform the client, and its items must never be copied into `messages`.

**Final message.** The complete response object that an SDK produces from a stream. SDK users read it instead of building a response from stream events. It has the same fields as a response without streaming, so `content`, `incomplete_content` and `stop_details` are all found there. In Python:

```python
with client.beta.messages.stream(
    model="claude-opus-5-6",
    max_tokens=32768,
    messages=messages,
    resumption={"type": "enabled"},
    betas=["resumption-2026-10-08"],
) as stream:
    response = stream.get_final_message()
```